**A beta call missing from the cloud clients**

Hana tests software for a logistics firm and wants to try having Claude operate a desktop application. One team at her firm uses Bedrock and another uses Vertex. On their version 0.29.0 of the Anthropic TypeScript SDK, she finds no method in either client for creating a message with beta features.

Version 0.30.0, released 2024-10-22, is the one to reach. It added a new model and the `computer-use-2024-10-22` beta for computer use. The same release added this method for both Bedrock and Vertex:

```
beta.messages.create()
```

Both teams therefore need 0.30.0 or later to find `beta.messages.create()`. Hana should keep in mind that `computer-use-2024-10-22` shipped as a beta in that release, and that the identifier has to be written exactly, including its date.